**Coding assistant on Claude: promptable or not? It only does programming.**

Promptable. Claude Platform sorts offerings built on Claude into two classes, promptable and non-promptable, by what the product's end customers can do, and a coding assistant is one of the typical promptable offerings. In the typical version, end customers describe any feature, fix, or script, and they get back code and explanations.

A programming focus doesn't change that for the typical product, because the customer still chooses what to ask for. One user might request a new login form, and another might ask for a bug fix or a file-renaming script. If your tool works differently from this description, classify it by what your own end customers are able to do with it.